Amazon S3 and AWS KMS are the two services to prepare when you want your own bucket and your own encryption keys for Claude running through AWS. S3 is the supported provider for customer-owned storage, so a Google Cloud Storage bucket is not an option here. KMS is where customer-managed encryption keys come from. This pairing describes the beta Enterprise Frontier Safeguards (EFS) offering on Claude Platform on AWS.